If a guide reaches the Claude Messages API as one `search_result` split into authentication, rate-limit and error-handling blocks, an answer that uses only the hourly limit is attributed to the second block and nothing else. Blocks count from 0 and the end index is exclusive, which explains the values 1 and 2. The guide's `source` and `title` are carried over unchanged into an object of type `search_result_location`.

```json
{"type": "search_result_location",
 "cited_text": "Rate Limits: The API allows 1000 requests per hour per key.",
 "source": "https://docs.company.com/api-guide",
 "title": "API Documentation",
 "search_result_index": 0,
 "start_block_index": 1,
 "end_block_index": 2}
```